Two rows in a spreadsheet kept getting merged. A developer at a language-tutoring company was listing where the team calls Claude, and wrote "Google Cloud" once, with a single answer for who keeps the prompts. Google Cloud needs two rows, because the answer depends on the data processor.

On Claude Models on Google Cloud (Anthropic managed), Anthropic is the data processor, so Anthropic's own arrangements are the relevant ones. Those are zero data retention (Legacy ZDR), which keeps prompts and responses from being stored at rest after the response returns, except to comply with law or combat misuse, and HIPAA readiness, which retains data with safeguards for protected health information.

On Claude Models on Google Cloud (Google managed), the cloud provider is the processor. Amazon Bedrock belongs in that same group. For those rows, the developer takes the answer from the provider's data retention and compliance policies.